Summary indexed documents, when measured against traditional retrieval-augmented generation (RAG) methods for searching a collection with an LLM, offers two advantages. It ranks documents for retrieval in a more efficient way, and it uses less context. The approach is itself an advanced kind of RAG: Claude produces a concise summary of each document in the corpus and afterwards ranks those summaries by relevance to the query being asked.